**The show-logs item under Help > Troubleshooting in Claude Desktop**

The show-logs item under **Help > Troubleshooting** makes Claude Desktop save a zip file of its logs in your Downloads folder. It's labeled **Show Logs in Finder** on macOS, **Show Logs in File Explorer** on Windows, and **Show Logs in File Manager** on Linux. This is how you get `ssh.log`, the record of Desktop's SSH connections. Look through the files before sending them, because they can include names and other details from your environment.